**Would a long-term Bedrock token be fine for my production Claude service?**

*Regenerating short-term tokens is tedious, and I've heard the long-term kind can be left alone. What's the catch?*

AWS recommends long-term Amazon Bedrock bearer tokens, also called API keys, only for exploration. Such a token stays valid until its expiration date, and one that has no expiration date never expires. Its permissions are those of the IAM user it belongs to. For long-lived access to Claude in Amazon Bedrock on the `bedrock-mantle` endpoint, the recommended and most secure path is a Bedrock service role with AWS-managed keys, which Bedrock assumes on your behalf when you call the API.